An engineering operations manager has just announced Claude Code to her developers, and the same questions keep arriving in Slack: does it work in my editor, where does my code go, what should I try first. She is typing each answer from scratch.

Part 3 of Anthropic's Claude Code communications kit is a quick reference made for this moment. It gives admins one-line Slack replies to the questions developers ask most, a set of prompt templates for everyday tasks such as fixing bugs, refactoring and opening pull requests, and a directory of links.

The kit is draft copy, so she should rewrite the replies in her organization's voice and fill in any bracketed placeholders. Claude Code also ships frequently, so she should check version-specific details against code.claude.com/docs before sharing them internally.